**I just had Claude draft something in Claude Docs. Can my coworkers already see it? I'm on my phone and want to send it to one of them.**

Nobody else can see it yet, because a new doc in Claude Docs is private to you until you share it. Docs are saved in the Artifacts tab and are shared like any other artifact: open the doc and click "Share." Your phone is the obstacle here. The Claude app for iOS and Android can't change sharing settings, although you can create, view, and edit docs in it. Open the doc in Claude on web or desktop to share it with your coworker.